A lettings agent has a stack of tenancy paperwork in PDF form and wants to know where an AI agent could get a reliable routine for filling it in. One such routine is FORMS.md, a file in the pdf skill of the research-agent demo in the GitHub repository anthropics/claude-agent-sdk-demos, at the path `research-agent/.claude/skills/pdf/FORMS.md`. It gives Claude a procedure for filling out PDF forms, and it opens with a warning in bold: "CRITICAL: You MUST complete these steps in order. Do not skip ahead to writing code." The first step is a check for fillable form fields, and its result sends Claude down one of two sets of instructions, "Fillable fields" or "Non-fillable fields." The scripts that the procedure calls are run from the directory that holds FORMS.md.